**Seeing plugin usage per member**

An ungrouped request for plugin usage in the Claude API does not say which member a row's activity belongs to. To break the numbers out per member, the request has to add `group_by[]=user_id`. Only then do the rows carry a tagged user identifier with the `user_` prefix, in the form `user_...`. In the response of Get Plugin Usage (`/v1/organizations/analytics/plugins`), that identifier is delivered in the field named `user_id`.